**Where to find local setup help for Zoom Apps**

A developer who needs to run a Zoom App locally, configure ngrok and preview the UI in a browser can find those topics together in one Debugging Guide. It belongs to the `zoom-apps-sdk` skill of the Zoom plugin, a Claude plugin whose job is to help plan, build and debug Zoom integrations. The plugin's directory is `partner-built/zoom-plugin` in the anthropics/knowledge-work-plugins repository on GitHub.